Context editing is a Claude API feature that removes tool results once they have gone stale. Each clear it performs costs a cache write, so it should be set up to clear in a few large batches instead of many small ones. Anthropic measured it on an issue-triage agent, using an earlier Claude model without preserved thinking. On the short run of 20 issues, context editing made the run 73% more expensive, and on the longer variant of the job it left the cost unchanged.